**I'm wiring up the controls for a code map playground and assumed layers should be checkboxes while the overall view uses preset buttons. Is that how the Playground plugin's template does it?**

Yes, that matches. The code map template of the playground skill in Anthropic's claude-plugins-official repository pairs each decision with a control. The system view uses preset buttons, such as Full System, Chat Flow, Data Flow and Agent System. Visible layers use checkboxes, such as Client, Server, SDK, Data and External. Connection types also use checkboxes, with color indicators added, for example Data Flow in blue, Tool Calls in green and Events in red. Component feedback uses a click-to-comment modal containing a textarea. Zoom level uses +/−/reset buttons that scale the SVG for detail.